**Enable Claude Tag in Slack** is the switch that turns Claude Tag off. Claude Tag is Claude working in a team's Slack channels, offered on Team and Enterprise plans. The switch is an organization-wide setting at the top of the Claude Tag admin page, `claude.ai/admin-settings/claude-tag`. Switching it off affects more than channels, because it also turns off direct messages with Claude.